**`POST /search` in the Notion API**

`POST /search` is the Notion API's search endpoint, as described by the notion-api skill in the anthropics/claude-tag-plugins repository. It matches titles only. When `query` is omitted, the call lists all accessible objects. The body has this shape:

```
{query, filter:{property:"object", value:"page"|"data_source"}, sort:{direction, timestamp:"last_edited_time"}, start_cursor, page_size}
```

The `filter` limits results to pages or to data sources, and `sort` takes a direction along with the `last_edited_time` timestamp.